**Feeding the eval its own answer key**

If the reference answers score 70% in an eval built for a Claude app, something in the wiring is wrong, because they should land near 100%. A constant reply or empty output that earns a solid score is equally telling, since it should land near 0%. Both probes need to pass through the runner and the grader together, end to end, ahead of any paid full pass. The answer key, or any input that must pass, is called the oracle; the empty or constant output is called the null.